**If Claude draws a diagram with tldraw and I then move things around by hand, it picks up on my edits, right? I'd rather not describe every change in words.**

That matches what the tldraw listing on the Claude marketplace claims. According to the listing, when you edit a drawing, the AI sees your changes in real time. It can then do one of three things with them: build on your changes, refine them, or use them as a starting point for other tasks. So if you rearrange a flowchart yourself, the listing's description has the AI working from your edited version of the drawing.